**Questions and answers: connecting Claude to other Google Cloud services**

**Can Claude work with data in BigQuery?**
A hands-on tutorial for Claude on Google Cloud, the offering that runs Anthropic's models on Google Cloud, demonstrates this. The connection between Claude and BigQuery goes through Cloud API Registry.

**What does the tutorial build?**
The result is an agent driven by natural language. It discovers datasets, reads their schemas, and runs SQL queries.

**Do customers report using Claude alongside Cloud Run?**
Two people quoted on Anthropic's Claude on Google Cloud page mention it. Amjad Masad, a Founder and CEO, said his company's AI agent "is made more powerful through Anthropic's Claude models running on Vertex AI." He said the integration lets the company easily connect with other Google Cloud services, Cloud Run among them, which work together behind the scenes to help customers turn ideas into apps.

**Who is the second?**
Justin Watts, a Distinguished Engineer, named both Cloud Run and GKE (Google Kubernetes Engine) as core Google Cloud workloads at his company. In his words: "We get a model that excels at tool calling on a comprehensive platform that integrates with our core Google Cloud workloads like GKE and Cloud Run — that's the magic."

**How did Watts sum up the arrangement?**
He called getting Claude on Google Cloud's Vertex AI a win-win. Neither he nor Masad named a particular Claude model version.